When Claude calls a slow tool and the loop hands the work to the background, there is no output to return yet, but the call still gets an answer. With async tools in the Messages API, the loop replies using a `tool_result` block for that call's `tool_use_id`, with content such as "Started the tests of api. They are still running." The Python dict for the block includes `"status": "running"`, and a block with that status is called a running result.